**Handing off one administrative area without adding an Owner**

The Owner of a Claude Enterprise organization at an architecture firm keeps forwarding invoices to the office manager, Deb. Promoting Deb to Owner would end the forwarding but would hand her far more control than she needs.

Admin permissions on a custom role fit this case. A custom role is a set of permissions assigned to groups, and alongside capabilities and connector permissions it can open specific administrative areas, such as billing or privacy, without making the member an Owner. The Owner goes to Organization settings > Roles, creates or edits a role, sets Billing on the Permissions tab, selects a group that includes Deb, and clicks "Save role."

Deb's own role must then be set to "Custom." Admin permissions apply only to such members; anyone with the User, Admin, Owner, or Primary Owner role keeps the access that role grants.